**I use Claude's Chat for some things and Cowork for others, and I'm forever forgetting where I made something. Do I have to look in two places for my stuff?**

Not according to Anthropic's changelog entry of July 7, 2026, which says that Chat and Claude Cowork now share a home. Your projects and artifacts from both are in one place, whether they came from Chat or from Cowork.

Anthropic announced the shared home in the same entry, labeled Beta, that brought Cowork to web and mobile. That entry was listed for Individual accounts and described a rollout over several weeks, with the Max plan coming first.